Suppose a developer tunes a prompt for several rounds, sees the eval score climb, and then moves the Claude app to a different model to save money. Nothing guarantees that the improvement comes along. In measurements on two model families, prompt edits earned +30 and +15 points, and each gain was tied to its own model. The tuning effort is then spent on the wrong target. The ordering rule that prevents this in a cost-reduction search is to freeze the model first and hillclimb the prompt afterward.